A worker that has not yet returned may still be adding to its answer file, so checking that file early would catch it half-written. For this reason the orchestrating session in the math-proof plugin's `/math-proof:siege` skill waits for the whole wave, the batch of workers launched together in one message with one per query file, before checking anything. Those workers are of type `math-proof-worker` or `math-proof-worker-deep`. Once all are back, the session calls the bookkeeping script as `SCRIPT answers DIR {Q1} {Q2} …`, passing the run directory and the stems of the wave's query files.